**Labeling the turns of one chat in C# OpenTelemetry traces**

A chat application built on the Claude API sends several requests per conversation, and its traces can carry an identifier such as `"conv_42"` for each of them. With the Anthropic C# SDK, create one derived client for that chat and route its `Messages.Create` calls through it. The identifier goes into `ConversationId` within `OpenTelemetryRequest`, applied by `client.WithOptions`.

```csharp
var conversation = client.WithOptions(options => options with
{
    OpenTelemetryRequest = new() { ConversationId = "conv_42" },
});

await conversation.Messages.Create(parameters);
```